A security analyst at a logistics firm hears that an employee keeps trying to open documents in Claude.ai that they aren't allowed to see, and she wants a record of each refusal. The Compliance API activity feed holds it. She calls `GET /v1/compliance/activities` and looks for activities whose `type` is `claude_file_access_failed`, each of which records that a user was denied access to a file in Claude.ai.

Every such activity carries `claude_file_id`, the ID of the refused file, for example "claude_file_01HX...". When the attempt came through an artifact, `claude_artifact_id` names it, and when it came through a project, `claude_project_id` names that project. Both are optional and can be null. The `actor` field describes who made the attempt. The feed is paginated, so she keeps requesting pages until `has_more` is `false`.